**A sales spreadsheet pasted in as text**

A retail analytics tool converts a large sales export to text and pastes every row into the Claude API prompt, just to ask which region grew fastest. Thousands of rows are billed as input for a one-line answer.

The Files API plus code execution fits this job. The file is mounted in the code execution sandbox, the model computes over it there, and only the answer enters the context. The table itself stays out of the prompt.

The pattern suits large tables and artifacts from which something has to be extracted or calculated. When there is nothing to extract or compute, the developer should skip it, for two reasons. The round-trip to the sandbox then only adds tokens, and sandbox container time bills hourly beyond a free allowance.